hookify is an official Claude Code plugin for automation rules. It creates hooks, which are automatic actions in Claude Code, from conversation patterns. In the plugins reference of the claude-automation-recommender skill, hookify sits under Git & Workflow next to commit-commands, and the skill recommends it when a user wants automation rules.